**Q: Two brittle spots in my TypeScript Agent SDK host app: I find rows in the `/context` usage data by comparing display names, and some subscription users showed up as "Claude API" in account info. Has either improved?**

Both changed in version 0.3.352 of the Claude Agent SDK for TypeScript.

For `/context`, the release added an `id` to each category in the structured usage. A host can look a row up by its `id` and drop the display-name matching.

For account info, the release changed `subscriptionType` for a subscription login whose plan is unknown. That case reports "Claude subscription" instead of "Claude API". If your app compares `subscriptionType` against fixed strings, add "Claude subscription" to the values it recognizes.